**Q: I'm fairly new to this. My little app shows Claude's thinking as it comes in so people can tell something is happening while they wait. Now that I'm on Claude Sonnet 5.6, what can I show them instead?**

You can show a streamed token count, which is in beta. Anthropic suggested this in its Dec 21, 2026 changelog entry for apps that stream thinking to show progress. The suggestion exists because thinking summaries, the summaries of Claude's thinking, no longer stream on Claude Sonnet 5.6 or Claude Opus 5.6. On those two models a summary arrives all at once when its thinking block finishes, so it no longer gives your app a running display of progress.